`.metadata.creationTimestamp` is the Kubernetes field that shows when a sandbox object in self-hosted Claude Managed Agents was created. It matters in a database restore, where the `/workspace` files at risk belong to sessions created since the backup. List it per environment, with that environment's namespace after `-n`:

```bash
kubectl -n cma get sandboxclaims -o 'custom-columns=NAME:.metadata.name,SESSION:.metadata.labels.anthropic\.com/session-id,SANDBOX:.status.sandbox.name,CREATED:.metadata.creationTimestamp'
```

On Google Kubernetes Engine (GKE), write `sandboxes` instead of `sandboxclaims`. Docker Compose deployments get a volume's creation time from `docker volume inspect <name>`.